**Q: We're pulling historical queue and agent numbers out of Zoom Contact Center. Which classic scope has those APIs?**

Look at `contact_center_report:read:admin`, Zoom's classic OAuth scope for viewing all contact center report information. According to the `classic-scopes.md` reference in the Zoom plugin for Claude, it is associated with seven historical dataset APIs: engagement, disposition, queue performance, flow performance, agent performance, agent timecard and outbound dialer performance.

It also covers these report APIs:

- List historical queue reports
- List historical detail reports
- List historical queue's agents reports
- List historical agent reports by queue
- List agent leg reports
- List agent's status history reports
- List agent's time sheet reports